An attendee following along at home finds that their setup can't hand work to another agent, yet a task calls for a month-long forecast. The `forecasting` skill in StockPilot (Code with Claude 2026, workshop W5) has a fallback. It describes `callable_agents`, the feature used to delegate to the `forecaster` subagent, as a research-preview feature. If `callable_agents` isn't available, the skill tells the agent to compute the rolling mean inline itself and set `confidence ≤ 0.55`. That value sits below the 0.6 threshold in the reorder-policy skill, which escalates any forecast with `confidence < 0.6`. The result is that the forecast goes to human review instead of triggering an automatic order on a number the agent couldn't validate.